**Getting repository configuration to apply in Slack**

Two conditions have to hold before a repository's Claude Code configuration influences work requested from `@Claude` in a Slack channel. An admin must have granted the repository to that channel, and the message must name it. Together they cause Claude to clone the repository, and the clone is what brings the configuration into effect. The step is needed because every new Claude Tag session opens in an empty sandbox, with nothing checked out.